# Test plan for the coordinate helpers of a TypeScript computer toolset driver

A driver for the computer use tool in the Claude TypeScript SDK (the computer toolset class is in beta) needs a pair of helpers whenever its screenshots and its display differ in size. `toDisplay()` runs on each `coordinate` and `start_coordinate` before the driver acts. `toScreenshot()` runs on the position that `cursor_position` reports. A `zoom` `region` is scaled by the same factor. The code under test:

```typescript
import { ToolError } from "@anthropic-ai/sdk/helpers/beta/toolsets";

const SCREENSHOT_SIZE = { width: 1280, height: 720 };
const DISPLAY_SIZE = { width: 2560, height: 1440 };

function toDisplay(coordinate: number[]): [number, number] {
  const [x, y] = coordinate;
  const { width, height } = SCREENSHOT_SIZE;
  if (x < 0 || x >= width || y < 0 || y >= height) {
    throw new ToolError(`[${x}, ${y}] is outside the ${width}x${height} screenshot`);
  }
  return [
    Math.floor((x * DISPLAY_SIZE.width) / width),
    Math.floor((y * DISPLAY_SIZE.height) / height)
  ];
}

function toScreenshot(x: number, y: number): [number, number] {
  return [
    Math.floor((x * SCREENSHOT_SIZE.width) / DISPLAY_SIZE.width),
    Math.floor((y * SCREENSHOT_SIZE.height) / DISPLAY_SIZE.height)
  ];
}
```

| Case | Call | Expected |
| --- | --- | --- |
| Center | `toDisplay([640, 360])` | `[1280, 720]` |
| Last valid pixel | `toDisplay([1279, 719])` | `[2558, 1438]` |
| One past the edge | `toDisplay([1280, 0])` | throws `ToolError` |
| Negative value | `toDisplay([-1, 10])` | throws `ToolError` |
| Rounding down | `toScreenshot(2559, 1439)` | `[1279, 719]` |

The two failing cases must throw rather than return a nearby pixel. A helper that nudges `[1280, 0]` to the edge would click a place Claude never picked. For that case the message reads `[1280, 0] is outside the 1280x720 screenshot`.

Two further tests cover the constants. First, the screenshot's proportions should equal the display's, and 1280x720 and 2560x1440 are both 16:9. Second, every full screenshot taken during a session should measure exactly `SCREENSHOT_SIZE`, since the driver is meant to hold one size from the first call to the last.